**Keeping global entry points after leaving the OpenAI Apps SDK**

Letting people open your MCP App from Claude's **Artifacts** page and pin it to the sidebar is the job of entry points. They require a remote server, depend on organization access, and for a directory connector work only under a Verified listing. During a move from the OpenAI Apps SDK to the MCP Apps SDK, go through each tool and check what more Claude needs to mark it as a global entry point. This check applies if your tools already declare them under the `openai/ui` key.